A Message Batches API submission in the Anthropic Python SDK takes three imports, a client and one `create` call. It hands Messages API requests to the Claude API for asynchronous processing. Every entry in `requests` is a `Request` pairing a `custom_id` with `MessageCreateParamsNonStreaming` parameters; further entries go in the same list.

```python
import anthropic
from anthropic.types.message_create_params import MessageCreateParamsNonStreaming
from anthropic.types.messages.batch_create_params import Request

client = anthropic.Anthropic()

message_batch = client.messages.batches.create(
    requests=[
        Request(
            custom_id="request-1",
            params=MessageCreateParamsNonStreaming(
                model="claude-opus-5-6",
                max_tokens=16000,
                messages=[{"role": "user", "content": "Explain quantum computing basics"}]
            )
        ),
    ]
)
```